A postdoc in protein engineering needs a single page that lets a prospective collaborator grasp his project quickly, and he is unsure what belongs on it. Page 1, called Core Idea, of the Problem Ideation Document gives him a template. This 2-page document is what the Intuition Pumps skill in Anthropic's bio-research plugin asks Claude to produce at the end of an ideation session. Page 1 has six items. The Title is a concise project name. The Question is the biological question being asked. The Approach says how it will be answered. What's Novel names the unique angle. Why It Matters gives the potential impact. The last item, Intuition Pump(s) Used, records which of the skill's idea-generating prompts, such as "Pick a New Axis," prompted the idea.